An editor at a personal-finance site has a long export of topics that rival sites appear for in search and hers does not. Her writers can cover perhaps six this quarter, and she needs a defensible order.

Ranking such a list is the purpose of `ahrefs-content-gap`, one of the twelve read-only Agent Skills in the Ahrefs Skills - Automations.app plugin on the Claude marketplace. It prioritizes Ahrefs Content Gap opportunities by three criteria: competitor relevance, SERP evidence, and business fit. SERP stands for search engine results page.

Each criterion corresponds to a question she would ask anyway. Is the competitor a relevant comparison? What do the search results show? Does the topic suit her business? To use the skill, she opens the plugin's page on claude.com and selects "Add to Claude".